Since an upgrade to the `anthropic` Python SDK 1.x, a language-tutoring app skips one branch of its failure handler. The branch first checks the class of the response attached to a Claude API error, then reads from it.

The class check is the cause. SDK 1.x returns objects from `httpx2`, a fork of `httpx` whose types carry the same attributes, so attribute reads need no edits. Only `isinstance` checks and annotations that name `httpx.Response`, `httpx.Request`, `httpx.Headers` or `httpx.URL` must change to their `httpx2` counterparts.

```python
# Before (err is an APIStatusError)
if isinstance(err.response, httpx.Response):
    log(err.response.headers)

# After
if isinstance(err.response, httpx2.Response):
    log(err.response.headers)
```

The module also needs `import httpx2`. The line that reads `err.response.headers` is the same in both versions.